An engineer at a game studio wants an agent to clone level-design repositories and run Python validation scripts. The studio hosts Claude Managed Agents (beta) sessions on Kubernetes with Anthropic's `cma-sandboxes` Helm chart, which starts one pod per session. The published sandbox image is Alpine Linux with `bash`, `curl`, `jq`, and the `ant` CLI, and agents can't install packages mid-session.

Extra tools such as Git and Python go in through custom images:

1. Build both images, the dispatcher's and the sandbox's, from the repository at the release's tag. The Install section of the chart's install guide on GitHub lists the commands.
2. Push them to the studio's registry under the names `cma-dispatcher` and `cma-sandbox`. Use the chart's version as the tag, for example `0.1.2` for chart version 0.1.2.
3. Set `image.registry` to that registry.

If the studio pins image digests, the pinned values must be the digests of its own builds.